**Design note: choosing the cloud account for an EFS customer-owned storage bucket**

*Context.* Our team is adopting customer-owned storage in Enterprise Frontier Safeguards (EFS), which keeps a workspace's Sealed Safety Data in a bucket in our own cloud account. We plan to use Amazon S3. EFS is still in beta, and we use it under our agreement with Anthropic, which can include the Commercial Terms of Service, the Service Specific Terms, or the Internal use only terms.

*Options.* We could place the bucket in an existing account alongside other buckets, which is supported. Alternatively, we could follow Anthropic's recommendation: a dedicated account holding nothing but this bucket, and one that no other Anthropic organization has used for customer-owned storage.

*Decision.* We take the dedicated account.

*Constraint 1: nothing may delete the resources.* Losing the bucket, its encryption key, or the roles stops the bucket from working, and the deletion of any one of them is enough. Some test accounts run a cleanup job, so we will ask the team that manages the account to confirm that no automation removes these resources.

*Constraint 2: no reuse by another organization.* First use binds four things to our Anthropic organization: the bucket, the bucket's name, its key, and its roles. The binding happens when someone selects the bucket for a workspace and saves, when a workspace is created with it, or when an API attach request first succeeds. We treat that as permanent, so we will not plan for a second Anthropic organization to use any of the four for customer-owned storage.